A solar installer prices its quoting service per customer session. The spreadsheet behind that price adds up the system prompt, the customer's messages and the results from a roof-measurement tool. Claude's reasoning is left off the input side, on the assumption that reused reasoning is not counted again. Reported input keeps exceeding the estimate.

The omission explains part of the gap. When a Claude API application combines thinking with prompt caching, thinking blocks passed back during tool use are cached along with the rest of the request, even though they cannot be marked with `cache_control`. When they are read from the cache, they count as input tokens in the usage metrics.

Cost calculations and token budgets should include them. For real totals, add `cache_read_input_tokens`, `cache_creation_input_tokens` and `input_tokens` from `usage`, and apply the cache read price for the model in use, since that price differs by model.